`skills/setup-zoom-oauth/SKILL.md` and `skills/setup-zoom-mcp/SKILL.md` are both primary entry skills in the Zoom Plugin, which is kept in the anthropics/knowledge-work-plugins repository on GitHub. The `setup-zoom-oauth` skill chooses the auth model and the redirect flow for a Zoom app. The `setup-zoom-mcp` skill has a different job, which is planning a Zoom MCP workflow for Claude.